It's late afternoon and Keisha, a program assistant at a youth arts nonprofit, has a spreadsheet of survey comments she wants summarized in her organization's Claude account. A few comments name families and describe personal circumstances, and she hesitates over whether to paste them. Staff on Claude Team or Enterprise plans can apply one test when in doubt, and it needs no legal training: "would I be comfortable if a colleague saw this in a shared project?" If the answer is no, they leave the material out or strip the identifying details first. Keisha wouldn't want a coworker reading those family names beside the comments, so she removes the names and other identifiers, then asks Claude to summarize the cleaned version.